**Five tabs and no idea which one is stuck**

Hana, a tech lead, runs five Claude Code sessions in separate terminal tabs, one per feature branch. She cycles through them constantly to find out which has finished and which is blocked on a question.

Session status in the terminal solves this when the terminal implements the OSC 7501 Program Status Protocol. Such a terminal can show whether each interactive Claude Code session is working, waiting on the user, or done, which helps with long tasks or several sessions at once.

There is nothing to turn on in Claude Code. Status reporting does require Claude Code v2.1.295 or later, which she checks in her shell:

```bash
claude --version
```

Her terminal's own documentation says whether it implements the protocol and where the status appears. She also starts the sessions outside tmux, since inside tmux Claude Code checks tmux for support instead of her terminal.